**Walkthrough for Argo CD users: removing an MCP tunnel install from a cluster**

Argo CD has few instructions of its own for removing one install of a Claude Enterprise MCP tunnel. Wherever none exist, the Helm instructions apply, as they do for `kubectl apply` and Kustomize. The commands below use the name `mcp-tunnel`; substitute your install name everywhere if it differs. This walkthrough covers the cluster-side work of two steps: stopping the install and deleting its credentials. Token and certificate authority (CA) revocation come between them.

**Stop.** Turn off automated sync first. Then scale to zero and wait, without `helm uninstall`:

```bash
kubectl -n mcp-tunnel scale deployment/mcp-tunnel --replicas=0
kubectl -n mcp-tunnel wait --for=delete pod --timeout=330s \
  -l app.kubernetes.io/instance=mcp-tunnel,app.kubernetes.io/component=gateway
```

Delete the install's Application after the pods are gone. A `kubectl apply` user would delete the resources in the install's manifests at this point.

**Find the Secrets.** Run `kubectl -n mcp-tunnel get secrets`. Setup stores the CA and server certificate in `mcp-tunnel`. The ones that you created may include `tunnel-connect` for the connect token, `tunnel-setup` for the setup token, `tunnel-ca` for your own CA, and `tunnel-tls` for your own server certificate. Trust the listing over this list, since replacing a connect token or your own CA changes the name.

**Delete and verify.** Edit the first command so that it names every Secret you found:

```bash
kubectl -n mcp-tunnel delete secret mcp-tunnel tunnel-connect
kubectl -n mcp-tunnel get pods,secrets
```

Renewal pods can stay on Argo CD; nothing else from the install should appear. For a failed setup Job or its pods, run:

```bash
kubectl delete job,sa,role,rolebinding,netpol -n mcp-tunnel \
  --field-selector metadata.name=mcp-tunnel-setup
```

An object that still refuses to go needs its `argocd.argoproj.io/hook-finalizer` finalizer removed, which `kubectl edit` can do.